The `mcp-tunnel/` directory is what you replicate to run a Docker Compose deployment of Claude Platform MCP tunnels (research preview) on several VMs. Copy it to each host, set the `TUNNEL_TOKEN` environment variable there, and start the containers. All replicas can share one tunnel token and one set of certificates. On a host in the programmatic-access flow, the commands are:

```bash
cd mcp-tunnel
export TUNNEL_TOKEN=$(sudo cat data/tunnel-token)
docker compose up -d
```